Sticky notes on a monitor are how one developer at an airline tracks the end-of-life dates of the Claude models behind several internal tools, including a malware sample classifier on Claude Mythos 5. Planning season has arrived, and the manager wants to know how long each tool can keep running before a migration.

A single Claude Platform page replaces the notes. "Model deprecations," found at https://platform.claude.com/docs/en/about-claude/model-deprecations, gives the lifecycle status and retirement commitments for every Claude model, so the developer can check each tool's model in one place.

For the classifier, Claude Mythos 5 was released on June 9, 2026. Its status is Active (verification required), meaning access is limited to organizations verified through Anthropic's verification programs. Its retirement is set for not sooner than June 9, 2027, which is an earliest date. Claude Mythos 5.2 is the current Mythos model.